# Troubleshooting `claude --teleport` in Claude Code

`claude --teleport` pulls a Claude Code cloud session, one that runs on cloud infrastructure, into your terminal. These entries cover the git and account conditions that can stop it.

**An error names two different repositories.**
Your checkout belongs to a different repository than the session does, and the message shows both. Teleport must run from a checkout of the same repository, and a fork does not qualify.

**Claude Code asks you to confirm the checkout.**
It couldn't parse your remote into a hostname. An SSH host alias such as `git@work:owner/repo.git` causes this. The checkout is accepted when the remote's owner and repository name match those of the session's repository.

**Teleport prompts you about uncommitted changes.**
A clean git state is required. Stash the changes at the prompt, or commit them before you start.

**You are signed in under another account.**
Authenticate to the claude.ai account that was used in the cloud session. If you're signed in with an API key or Console account, run `claude auth login` in your shell and sign in with claude.ai.

**The output says `was not checked out`.**
Stop any commands Claude is still running in your checkout. Then run the git commands from the output in your own terminal. The session's branch also has to have been pushed to the remote.

**The branch fetch fails.**
Teleport's fetch never pauses for terminal input. A git or ssh prompt for a password, a key passphrase, or confirmation of a new SSH host makes it fail, and the checkout then succeeds only if your clone already has the branch. For the passphrase and new-host cases, load your key into `ssh-agent` and run `git fetch` by hand once to record the host.